**Q: Called a tool, got back `InputRequiredResult` instead of output. What now?**

The server is telling you it needs input before it can finish. In the Model Context Protocol (MCP) Streamable HTTP transport, revision 2026-07-28, this is the Multi Round-Trip Requests (MRTR) pattern. Read the `inputRequests` in the result and gather what they ask for, such as user input or an LLM completion. Then retry the original request as a new POST that carries the original params together with the matching `inputResponses`.

The specification's example runs this way: the client POSTs `tools/call` with id 1, receives an `InputRequiredResult` asking for `elicitation/create`, collects the input, and POSTs `tools/call` again with id 2. The server then returns the final result.